When planning request rates for session retrieval through the Compliance API, sort the calls by how many limits they touch. Calls charged only to the shared limit (600 requests per minute for each parent organization) go to the local session endpoints, covering sessions on users' machines. Those that also spend a second per-parent budget target the remote session endpoints, covering cloud sessions. An extra, lower limit is reserved for one request shape, and counts it once the shared limit has admitted it: the remote session list with `order_by=updated_at`.